# Decision guide: continue the thread or start a new one?

A message thread is a beta feature of the Claude Messages API (header `message-threads-2026-08-12` on every request) that keeps a conversation on the server briefly. After each response, an application picks between two requests: a continue request, which sends only new messages plus `previous_message_id`, and a create request, which sends the full conversation with `system` and `tools` and begins a new thread. Three kinds of response need special handling.

**The response stopped with `pause_turn`: continue.** Point `previous_message_id` at the paused response and send `"messages": []`. Save any new `user` message until the turn is no longer paused. If the API returns a 404, send a create request with the whole conversation, and make sure the paused response is part of it.

**The response has `stop_reason: "refusal"`: create, with an edit.** The refused thread should not be continued. Build the new thread from a conversation in which the turn that triggered the refusal is either dropped or reworded.

**A fallback model wrote the response: create, with nothing left out.** When a request uses server-side `fallbacks`, check `usage.iterations` for a `fallback_message` entry. Such a response is not stored, since a thread keeps one model. The next request is a create request that holds the full conversation, including that response and your next message, and that still sends the server-side fallback beta header.

| Signal | Next request | Is the response resent? |
| --- | --- | --- |
| `pause_turn` | Continue with empty `messages` | Only when replaying after a 404 |
| `refusal` | Create | The triggering turn is removed or rephrased |
| `fallback_message` entry | Create | Yes |

The SDK's thread helper takes care of the refusal and fallback cases for you. A hand-written loop has to check for both.